"Talking Points & Anticipated Questions" is the seventh part of the fictional Miller sample of `/pre-meeting` output in Anthropic's Claude for Financial Advisors plugin. It has the advisor say "first, and plainly" that the quarter trailed the blended benchmark by 0.3 points, driven by the international underweight. It cites the financial plan as the planning platform last ran it, in May: an 81% probability of success, with retirement starting in 2030. Two likely client questions follow, each prefixed "Expect:" and paired with a prepared response. All figures are illustrative.